**`414` responses and request size limits**

`414` is the status that the Claude for Government gateway API returns when a request's URL is over 8 KiB or its query string has more than 256 parameters. Release 2026.11.06.1 added this as a breaking change. On the Compliance API, an `actor_ids[]` list that goes past those limits has to be split across requests. A second breaking change in that release limited Admin Console requests to 1 MiB, with plugin uploads as the exception.